**A security sprint wants everything on latest**

A marina's berth-booking backend is written in Go. Its document screen is built on the SDK's older beta file types, including a list result with `first_id` and `last_id`. A teammate proposes updating every dependency on Friday.

The Claude Go SDK deserves an exception. Before release 1.68.0, the types under `client.Beta.Files` match the shapes that the `files-api-2025-04-14` header returns. From 1.68.0 on, that namespace stops sending the header and returns the stable Files API shapes under `Beta`-prefixed type names, so a list becomes `{ data, next_page }`. Java has the same boundary at 2.59.0.

Code that depends on the old types should stay on an earlier release until it has migrated off them. Migration means moving to `client.Files`, replacing `after_id`/`before_id` loops with `page`/`next_page`, and reading `expires_at`. After that, the team can lift the pin.